Priya runs a two-person bicycle parts shop and wants an agent that writes a weekly pricing memo. It would need her sales exports, her competitors' public websites and the code behind her storefront, and she doesn't know how each one reaches the agent.

Anthropic's launch-your-agent skill for Claude Code handles this in its founder interview (`references/interview.md` in the GitHub repository anthropics/launch-your-agent). Q3, "Inputs", asks "What does it need to read or know to do this well?" and sorts every named input into a Claude Managed Agents primitive, meaning a configurable building block. The guide calls this step the heart of the config.

Her exports are content on hand, so they become Files attached to the session or deployment, or get pasted into the kickoff. Competitor sites are live public information, covered by `web_search` and `web_fetch`, already in the toolset. Her code becomes a GitHub resource on the session or deployment.